# Choosing how to surface Claude's todos in a Python Agent SDK application

**Does your application read the todo list at all?** The task-tracking tools (`TaskCreate`, `TaskGet`, `TaskUpdate` and `TaskList`, or `TodoWrite` in their place) are defaults only on Claude Opus 4.7, Claude Sonnet 4.6, Claude Haiku 4.5 and earlier models, under Claude Code v2.1.268 and later. Newer models track multi-step work without a written list. Opt a session in, for example with `CLAUDE_CODE_ENABLE_TODO_TOOLS=1` in the `env` option, only when your code consumes those tool calls.

**Do you need a log or a display?** For a record of activity, printing a line per `TaskCreate` or `TaskUpdate` call is enough. For a view of the current state, keep a `TaskTracker` class with a dict of tasks keyed by task ID, and render the summary again after each change.

**What goes in the display?** A useful summary has three parts: completed tasks over the total, the number with status `in_progress`, and one line per task. On that line, an in-progress task shows its active label, `activeForm`, if it has one, and every other task shows its `subject`.

```python
def display_progress(self):
    completed = len([t for t in self.tasks.values() if t["status"] == "completed"])
    in_progress = len([t for t in self.tasks.values() if t["status"] == "in_progress"])
    print(f"Progress: {completed}/{len(self.tasks)} completed")
    print(f"Currently working on: {in_progress} task(s)")
    for task_id, task in self.tasks.items():
        text = (
            task["activeForm"]
            if task["status"] == "in_progress" and task.get("activeForm")
            else task["subject"]
        )
        print(f"{task_id}. {text}")
```

**Is it one prompt or an ongoing exchange?** A single-shot `query()` call from `claude_agent_sdk` passes one prompt and streams back the messages. If you need to send messages to an agent while it runs, streaming input can take the place of the single-shot call.